**Stepping effort down on Claude Fable 5.1**

Effort is the primary control for trading intelligence against latency and cost on Claude Fable 5.1, and it is the setting to adjust when a task is slower or more expensive than it warrants. From the default of `high`, move to `medium` or `low`, but only where your evals show that quality holds. As a reference point, Claude Fable 5.1 at `medium` roughly matches the results of Claude Fable 5 at lower cost.